An office manager at a veterinary clinic once ran a script to fill a supplier order form, got a success message, and later found the delivery date sitting in the wrong box. She wants a way to catch such errors before the form goes out. The `/pdf-viewer:fill-form` command, part of the PDF Viewer plugin in Anthropic's knowledge-work-plugins repository, gives three reasons to use it instead of programmatic form filling.

The first is visual confirmation: the user sees each value land in the right box, not just a success message. The second concerns unnamed or unlabeled fields, which Claude can identify by looking at a screenshot of the rendered page. The third is easy correction, since the user can edit or clear any field in the viewer or ask Claude to fill the form again with new values.